"Claude for the legal industry" is a guide from Anthropic. According to its foreword, it does three things: it walks through each Claude product, it offers customer examples from across the legal industry, and it shares tips on how to roll out Claude inside an organization. The products that the foreword names are Claude, Claude Cowork and Claude for Microsoft 365.